**Briefing: rendering video in the Zoom Video SDK for Web**

*Scope.* This briefing summarizes rendering guidance from the Video SDK Web reference in the partner-built Zoom plugin for Claude, found in the anthropics/knowledge-work-plugins repository. The SDK builds custom video applications in the browser.

*Critical point.* The SDK is event-driven, and the reference labels this critical. An application must listen for events and then render or detach videos in response.

*Deprecated method.* `renderVideo()` is deprecated, and `attachVideo()` is the method to use. It returns a VideoPlayer element, which the application itself appends to a container in the DOM:

```javascript
import { VideoQuality } from '@zoom/videosdk';

const stream = client.getMediaStream();
await stream.startVideo();

const videoElement = await stream.attachVideo(userId, VideoQuality.Video_360P);
document.getElementById('video-container').appendChild(videoElement);
```

*Quality argument.* The second argument comes from the `VideoQuality` enum, which is imported from `@zoom/videosdk`. The example uses `Video_360P`, the value the reference recommends for most cases.

| Member | Value |
|---|---|
| `VideoQuality.Video_90P` | 0 |
| `VideoQuality.Video_180P` | 1 |
| `VideoQuality.Video_360P` | 2 |
| `VideoQuality.Video_720P` | 3 |
| `VideoQuality.Video_1080P` | 4 |

*Rendering options.* Four options are listed. WebAssembly mode is the default, and WebRTC mode provides direct streaming. Canvas rendering and video element rendering complete the list.

*For existing code.* Calls to `renderVideo()` should move to `attachVideo()`, followed by an `appendChild` call that places the returned element in the page.